**Why one person's instructions repeat across organizations**

Query two Claude Enterprise organizations that share a member, and that person's saved instructions for Claude come back identical in both responses. The repetition is expected, because the settings belong to the account, even though the request path names an organization. This applies to the claude.ai value, `conversation_preferences`, and to the Cowork value, `cowork_global_instructions`, as served by the beta `user_preferences` endpoint of the Claude Compliance API.